Consider the order of events in a webhook-driven ticket router built on Claude. First, the support ticket system sends a webhook event to your routing service. Next, the service classifies the ticket's intent. Finally, the service routes the ticket. This sequence is the push-based approach, which needs you to expose a public endpoint, and one example of a support ticket system that can fill the first role is Zendesk.